Priya spent Friday refactoring a login module with Claude Code and closed her terminal. On Monday she starts pasting old notes into a fresh chat to rebuild the context, which she doesn't need to do. The Claude Code CLI flag `--resume` (short form `-r`) reopens a specific session by its ID or name:

```bash
claude --resume auth-refactor
```

If she has forgotten the name, the flag can also show an interactive picker for choosing a session. Where an ID would go, she can instead pass the absolute path to the session's `.jsonl` transcript file.

Her teammate has a different case, because his work happened in a cloud session and he wants it in the terminal on his laptop. That job belongs to a separate flag, `--teleport`, which resumes a cloud session in the local terminal:

```bash
claude --teleport
```